Keiko leads a game studio's backend team, and she asks a practical question: when several automated reviewers look at one pull request, are they repeating each other, or does each have its own job?

In Anthropic's Code Review Plugin, the `/code-review` command launches 4 agents in parallel, and they cover three jobs:

- **Agents #1 and #2** audit for compliance with CLAUDE.md, the guideline files kept in the repository.
- **Agent #3** scans for obvious bugs in the changes. Its focus is what the pull request changed, not issues that existed beforehand.
- **Agent #4** analyzes git blame and history to find issues that depend on context.

So two of the four agents check Keiko's written guidelines, one hunts for bugs in the new changes, and one reads the code's past. All four review independently of one another.